**Breakdown fetched at 9:00, total at 9:20, and they disagree**

*Our PHP job calls the Usage and Cost Analytics API twice: once grouped by project tag, and later ungrouped. Could the data have shifted in between, and how would I know?*

It could have. Every response carries a refresh timestamp next to `data`. The field is `data_refreshed_at`, which the PHP and Java SDKs call `dataRefreshedAt`. C# and Go use `DataRefreshedAt`, beside `Data`.

Once you've confirmed that your sum includes the rows with no project or no tag value, compare the timestamp on the grouped report with the one on the total. Different values mean that a refresh happened between the two calls. Send both requests again, not only one. Reports by project and project tag are in beta under the header `analytics-usage-cost-2026-08-24`.